A newly hired head of transformation at a retail chain has a dozen ideas for AI and no sequence. Some colleagues want a company-wide rollout next quarter, others want to experiment first, and nobody has settled on a strategy. She needs an order of operations.

Anthropic's Enterprise AI Transformation Guide gives one in three steps:

1. Lay the foundation: strategy development, stakeholder alignment and governance.
2. Launch a pilot: carefully selected pilots that demonstrate value quickly while building expertise.
3. Scale impact: successful pilots spread across the business through structured rollout programs and centers of excellence.

The guide marks the order with the words "begin," "next" and "finally." Under this sequence, the colleagues pushing for an immediate rollout are asking for step three, and those wanting experiments are asking for step two. Her first job is step one.